Waits of 30 to 40 minutes to reach a human agent, and agents sometimes juggling three or four customers at once, marked customer support at Lyft in 2023. That year the volume of customer contacts reached an all-time high. Elyse Hovanesian, Product Lead for AI in Support at Lyft, summed up the period by saying, "We were in a really tough spot." Anthropic's case study on Lyft's later adoption of Claude treats that year as a critical inflection point.